**Briefing for a Product Manager: What the Eval Numbers on Our Claude Feature Mean**

You will see two kinds of model-graded number for the feature that uses Claude to explain release notes to customers, plus one human measure.

A *score* comes from a pointwise rubric. A second Claude call is given the input, one explanation and a rubric, and it returns a score with brief reasoning. We use it when no baseline exists or when you want an absolute figure per case. It suits open-ended text such as summaries, explanations and drafted emails, where quality criteria are clear but no single answer is correct.

A *win rate* comes from pairwise blind comparison. The judge sees the input and two outputs, typically the current system's and a baseline's, and chooses the better one, sometimes with a short rubric. We report it when you ask a comparative question, such as whether a migration or a v2 improved things.

You might expect that subtracting two scores answers the same question. It tends to be less accurate when criteria are fuzzy, because model judges choose between two candidates better than they position one on an absolute scale.

A high win rate has a blind spot. If every explanation drifts toward one style, each can still be judged "better than baseline", and a judge working case by case cannot notice. Where that is a risk, we add a programmatic or set-level diversity metric.

Some qualities resist even a written rubric; "does this legal brief demonstrate sound reasoning?" is that kind of question. For those, a person hand-grades a small curated subset. It may tell us more than a hundred model grades, but we cannot run it often.